You push a fix to a skill in your GitHub repository, and the running Claude Managed Agents session does not pick it up. This is expected, and starting a new session is the remedy. Skills under `.claude/skills` are discovered a single time, as the session begins, using whatever was checked out then. That state is the default branch unless the `github_repository` resource names a branch or commit in its `checkout`.